**I'm new to fintech and trying to understand why a company like Inscribe exists at all. Banks already have people who check applications, so what was going wrong?**

Anthropic's case study on Inscribe points to two pressures. Fraud tactics are becoming more sophisticated as digital transactions surge. Meanwhile, manual review, once a reliable safeguard, now creates bottlenecks that hinder growth and customer satisfaction. Inscribe saw this pain point across the industry and especially among emerging fintechs and digital-first banks. Its answer was a set of AI Risk Agents, powered by Claude, that automate fraud detection, document verification, and risk analysis for those institutions.